**Lab exercise: test a stream parser against a recorded Claude web search**

A recorded stream makes a useful fixture for a hand-written parser. Here `events` is a Python list of the decoded JSON `data` payloads from one Claude Messages API stream, in which `claude-opus-5-6` searched for New York City weather.

```python
import json

starts = {
    e["index"]: e["content_block"]
    for e in events if e["type"] == "content_block_start"
}

def deltas(i):
    return [e["delta"] for e in events
            if e["type"] == "content_block_delta" and e["index"] == i]

first = next(e for e in events if e["type"] == "message_start")
last = [e for e in events if e["type"] == "message_delta"][-1]

# 1. Block order and stop reason
assert [starts[i]["type"] for i in range(4)] == [
    "text", "server_tool_use", "web_search_tool_result", "text"]
assert last["delta"]["stop_reason"] == "end_turn"

# 2. Query
query = "".join(d["partial_json"] for d in deltas(1))
assert json.loads(query) == {"query": "weather NYC today"}

# 3. Pairing and delivery of results
assert starts[2]["tool_use_id"] == starts[1]["id"]
assert deltas(2) == []

# 4. Input tokens
assert first["message"]["usage"]["input_tokens"] == 2679
assert last["usage"]["input_tokens"] == 10682
```

Check 1 captures the layout of this recording: a short introduction, the search call, the results, and then the answer, which continues until the block at index 17 closes.

Check 2 exercises `input_json_delta` handling. The first `partial_json` fragment may be an empty string, and the JSON is parsed only after all fragments up to `content_block_stop` are joined.

Check 3 confirms that results live in their own block and point back to the call through `tool_use_id`. It also confirms that, in this recording, the results array came inside the start event with the stop event right behind it.

Check 4 catches a parser that keeps only the opening usage figure, which can be lower than the closing one.

The indexes and token counts describe this one run and are not constants of the API.